Yusuf is adding a "present my screen" button to an accounting firm's client portal. He has both a video tag and a canvas on the page and doesn't know which one to hand over when sharing starts.

The Zoom Video SDK for Web can answer that at run time. The singleton hierarchy guide in the Zoom plugin, kept in Anthropic's knowledge-work-plugins repository, has code call `stream.isStartShareScreenWithVideoElement()` before sharing, where `stream` is the object from `client.getMediaStream()`:

```javascript
// Check which element to use
if (stream.isStartShareScreenWithVideoElement()) {
  // Use HTMLVideoElement
  await stream.startShareScreen(videoElement);
} else {
  // Use HTMLCanvasElement
  await stream.startShareScreen(canvasElement);
}
```

A true result means `startShareScreen()` should receive an HTMLVideoElement. Otherwise it should receive an HTMLCanvasElement. Yusuf keeps both elements and lets the check decide.